`claude-lock.json`, the lockfile written by `ant apply` (`ant` CLI 1.30.0 or later), belongs in version control next to the resource files. The next run reads it to find the Claude API resources that already exist instead of creating them again, whether that run happens on your machine or in CI. The file has a second use: it lists each agent's ID, which you need to start a session.